An events coordinator is filling seats for a manufacturing conference in Chicago. He wants to invite operations directors at mid-sized manufacturers in the area, and he wonders whether one search can narrow people down by role, sector, place and headcount. Those four criteria match what Sprouts Data Intelligence names on its Claude marketplace page: it searches Sprouts.ai's B2B prospect database by job title, industry, location, company size and more. The search covers both contacts and companies, so he can look for individual people or for the firms themselves. Queries are written in natural language, so he states his criteria as a plain request, such as operations directors at mid-sized manufacturing companies in Chicago.